Selfie mode, in which users see their own video mirrored, takes one call in the Zoom Video SDK for Web. An app that wants this view awaits `stream.mirrorVideo(true)` on its media stream. When the app later needs to know whether mirroring is currently on, it reads the value returned by `stream.isVideoMirrored()`. The Zoom plugin for Claude shows the two methods together in its video-rendering guide.

```javascript
// Mirror your own video (selfie mode)
await stream.mirrorVideo(true);

// Check current mirror state
const isMirrored = stream.isVideoMirrored();
```